**Why a file reached a connector without asking**

A file can leave your computer for a claude.ai connector with no prompt from Claude Code if your permission mode and rules permit it. That holds for all uploads to Gmail, Google Drive and Microsoft 365, and for other connectors after their first transfer, including in a later session on that computer. The mandatory prompt in Claude Code's beta file transfers covers just the first transfer to each connector outside those three.